**Token costs of async tools**

Async tools in Claude Managed Agents (beta) let an agent make tool calls from short scripts and keep working while those calls run. The agent uses two tools supplied by the server: one starts scripts and the other waits. Their definitions count toward the input tokens of every model request. In addition, whenever a script gives output, the agent can read it in a new model request.